A load balancer at an online bookshop forwards `/check` to `/check/` with a redirect. Browsers cope with that, but the trial call to the shop's prompt-approval service keeps failing.

Inference hooks, the Claude Enterprise feature that asks an AI security server to allow or deny prompts and tool calls, don't follow redirects and count them as failures. A verdict must come back as HTTP 200 with a valid verdict body. The developer should enter the final URL as the endpoint, or remove the redirect, then click **Test connection** again. Three results describe problems with the reply:

| Result | Meaning |
| --- | --- |
| Non-200 status | The server answered with a status other than 200. |
| Unparseable response | The server answered, but the body is not a valid verdict. |
| Timeout | No verdict came back within the timeout. |